**Can I pass the prompt to `query()` positionally, and what comes back?**

*Coming from other Python libraries, I wrote `query("Create a Python web server")` and expected one response object. What does the Python Agent SDK actually want?*

Two adjustments are needed, and the signature shows both:

```python
async def query(
    *,
    prompt: str | AsyncIterable[dict[str, Any]],
    options: ClaudeAgentOptions | None = None,
    transport: Transport | None = None
) -> AsyncIterator[Message]
```

The leading `*` makes every argument keyword-only, so you must write `prompt="Create a Python web server"`. The return value isn't a single response either. It is an `AsyncIterator[Message]` that yields the conversation's messages as they arrive, so you consume it with `async for` inside an async function, as in `async for message in query(prompt="Create a Python web server"): print(message)`.